**Q: I'm about to open a repository I've never seen before, and I don't want Claude Code doing much without my say. Which mode should I pick?**

Use Manual mode, the Claude Code permission mode best suited to sensitive work and unfamiliar code. Its config value is `default`:

```bash
claude --permission-mode default
```

In Manual mode, Claude Code stops and asks you before most actions that edit files, run shell commands, or reach the network. On your computer, what runs without a prompt is limited to file reads inside your working directories and actions such as starting a subagent. So Claude can look through the project's files freely, but you answer a permission prompt for most steps that would edit a file, run a command, or go online.